**Parallel calls appeared even though they were switched off**

A developer tries to stop Claude from making parallel tool calls in the Claude API, yet the option appears to do nothing. Timing is the probable explanation. Tool calls that an earlier response already produced are unaffected by an option added to a subsequent request. To take effect, the option must be present on the very request that comes back with `tool_use`, so that is where `disable_parallel_tool_use` belongs.